# Design note: a skill script that changes or deletes things

**Scope.** This note covers a script in the `scripts/` directory of an Agent Skill that creates and removes resources when an agent runs it.

**No confirmation prompt.** A tool built for people might stop and ask before deleting. A skill script cannot. The shell in which an agent operates is non-interactive, and confirmation menus, password dialogs and TTY prompts all go unanswered. A script that blocks on one of them hangs indefinitely, so avoiding prompts is a hard requirement and not a matter of style.

**Safeguards expressed as flags.** Caution therefore moves to the command line. A `--dry-run` flag gives the agent a preview of what a destructive or stateful operation will do. For the destructive path, the author should think about requiring explicit confirmation through `--confirm` or `--force`. Other safeguards are also an option, and the choice should suit how risky the operation is.

**Behavior under retries.** An agent may issue the same command more than once. The create path should be idempotent, that is, safe to repeat. It follows "create if not exists," which is safer than "create and fail on duplicate."

**Exit codes.** An exit code is the number that a process returns when it ends. Each type of failure gets its own: one for a resource that was not found, another for invalid arguments and a third for an auth failure. The script's `--help` output lists the codes with their meanings so that the agent knows how to interpret each one.